Setting up a role in Greenhouse can be done through Claude. Jobs, openings, hiring teams and job posts, down to post locations, can be created and updated, while each job's interview plan and job boards can be reviewed. The Claude marketplace attributes these abilities, under the heading "Jobs and job posts", to the official Greenhouse MCP server, which connects Claude to a Greenhouse recruiting workspace.